A county health planner is putting together a briefing that touches several topics at once: how many children are vaccinated, how full the hospitals are, and how teenagers are faring emotionally. She wants recent numbers for all of them while working in Claude. PopHIVE Public Health Data, a plugin listed in the Claude marketplace, addresses this breadth. It gives access to near real-time public health data from PopHIVE dashboards across six areas: immunizations, respiratory diseases, chronic conditions, hospital capacity, injury/overdose rates, and youth mental health trends. Her three topics fall under immunizations, hospital capacity and youth mental health trends. She can install it through the "Add to Claude" link on the plugin's marketplace page.